Every program on a factory's floor terminals encrypts its connections with the library that comes with the operating system. A technician adding a Claude-powered maintenance helper, written in Rust, wants the new program to match the others and asks whether the client library can be switched over.

It can. TLS is the protocol that encrypts the connection to the Claude API, and the Anthropic Rust SDK (the `anthropic` crate) uses the rustls library for it unless told otherwise. The `native-tls` Cargo feature, an optional switch on the crate, puts the system's TLS library in place of rustls:

```bash
cargo add anthropic --features native-tls
```

A project that is content with rustls leaves `native-tls` off. The SDK requires Rust 1.94.1 or later and is in beta, so minor releases before version 1.0 can include breaking changes.